A workspace named Claude Code appears in a Claude Platform organization the first time a member signs in to Claude Code with a Claude Console account. Anthropic creates it automatically and adds that member, then adds each later member who signs in. Its job is to keep Claude Code traffic apart from other API workloads. Be careful with archiving: doing so disables Claude Code sign-in through Console billing for the entire organization.